The SDK client needs a Google access token to call Claude Models on Google Cloud (Anthropic managed), and on a local development machine one command makes that token available:

```bash
gcloud auth application-default login
```

This signs you in to Application Default Credentials, or ADC, which is where the client gets its token and which is separate from the gcloud CLI's own login. Running `gcloud auth application-default print-access-token` checks that ADC is working.